**The Participant tag of the Zoom CRC API**

Participant is the smallest of the five tags (endpoint groups) in the Zoom Conference Room Connector (CRC) API, holding just one operation according to the Zoom plugin's `crc.md` reference. That operation gets the participant identifier code, and its operation ID is written in lowercase with underscores.

```
GET /crc/participant_identifier_code   get_participant_identifier_code
```